Someone learning to put an interactive user interface on the Model Context Protocol (MCP) has two kinds of reading material for the MCP Apps extension. For guided reading there are two guides, "Build an MCP App" and "MCP Apps overview". For looking up the API itself, the documentation is published at its own address, https://apps.extensions.modelcontextprotocol.io/.